During a classroom visit, a principal notices that two groups are planning a budget for a food truck while a third group works through a column of bare calculations. He wants leveled materials that do not split a class this way.

The math reference of Anthropic's `k12-lesson-differentiation` skill covers this under rule R2: "Engagement must be preserved at the Below tier." The Below tier is the version for students below proficiency level, alongside the At and Above tiers. Claude is told not to assign interesting real-world problem contexts to At/Above and procedural drill to Below. All tiers get the same scenario and the same hook, with different supports. The reference calls this both a rigor and an equity requirement. Applied to the principal's example, all three groups would work on the food truck, and only the supports would differ.